Priya is building a Linux tool that captures video from online tutoring sessions, and she wants to know which picture sizes she can name in code. Her storage is limited, so she is weighing a small frame against a sharp one.

The Zoom Video SDK for Linux API reference in the Zoom plugin of Anthropic's knowledge-work-plugins repository answers this with the `ZoomVideoSDKResolution` enum, which has five values:

```cpp
enum ZoomVideoSDKResolution {
    ZoomVideoSDKResolution_90P,
    ZoomVideoSDKResolution_180P,
    ZoomVideoSDKResolution_360P,
    ZoomVideoSDKResolution_720P,
    ZoomVideoSDKResolution_1080P
};
```

The lowest choice is `ZoomVideoSDKResolution_90P` and the highest is `ZoomVideoSDKResolution_1080P`, with 180P, 360P and 720P between them. No 480P value appears in the list, so if Priya wants a middle setting she writes `ZoomVideoSDKResolution_360P` or `ZoomVideoSDKResolution_720P`.